**Tool calls that need a final result the first time**

Before marking a tool call as running with async tools on the Claude Messages API, check who made it. A call issued by Claude's code through programmatic tool calling takes only a final result, with no running result followed by a later one. The restriction covers that call alone: the same `user` message may also deliver a late result for another call that is async. You can recognize a code-made call by its `tool_use` block, whose `caller` field names code execution.